**Q: If old thinking blocks end up in Claude's prompt cache, are they free on later turns? And can they ever break the cache?**

A: They aren't free. Thinking blocks from previous assistant turns can be cached alongside other content (though never directly with `cache_control`), and they count as input tokens when read from the cache.

Whether they break the cache depends on whether the blocks survive the request. Thinking blocks that the receiving model can read, passed back unchanged, keep the cache intact. When the Claude API drops a thinking block that isn't preserved on a given request, the cached prefix for that request changes from the dropped block's position onward. That invalidation is limited to the messages cache. The tools and system caches remain valid.